**Tasks as metadata, not an execution model (SEP-1686)**

Tasks in SEP-1686, the Model Context Protocol (MCP) proposal created 2025-10-20, are architecturally metadata and not a separate execution model. A task augments an existing request and does not replace it. The original request/response flow stays intact, so the request still gets a response eventually. What the task adds is a polling-based mechanism for retrieving the result. The proposal describes the experimental tasks feature that shipped in the `2025-11-25` specification and is preserved as a historical record, without later protocol changes.